Span kind is one of two values that separate a request's Anthropic SDK span from its Claude API span, and `service.name` is the other. The span name can't do it, because both spans have the same name, which makes one request look like two in an OpenTelemetry trace. Duplicates can also come from a second library that traces the SDK. In that case, turn off one of the two, for example with `Anthropic(open_telemetry=False)` on a Python client.